**Q: What does an MCP working group actually produce? Is it just a discussion forum?**

It is meant to build things. In the Model Context Protocol (MCP) project, a working group exists to deliver a concrete solution. Its output takes one of three forms: Specification Enhancement Proposals (SEPs), reference implementations, or stewardship of an endorsed project such as the Inspector, the Registry or an SDK. The people who run it are called Leads, and the group lasts until its deliverables are complete. Transports is one example. If what you have in mind is a place for identifying and discussing a problem, that is the role of an MCP interest group instead.